Dropping the advisor model from a Claude Managed Agents (beta) agent that has not moved to the newer multiagent type takes one of two updates, depending on what else is listed. When other entries sit beside the advisor in the `agents` list, resend the block with its type unchanged and the advisor's entry left out. When the advisor stands alone in the list, send `"multiagent": null`. Both updates apply to agents on the older `coordinator` type.